A retail analytics team has an agent that fixes broken data pipelines on a mid-priced Claude model. The proposal is to let it escalate to a frontier model whenever a fix "feels hard."

That is the advisor pattern, where a cheaper executor consults a stronger model on hard decisions, and the proposed trigger is its weak point. Gating the consult well requires a cheap signal for which cases are hard. Asking the executor to recognize them itself demands the very judgment that it is missing.

Benchmarking comes before building. On Anthropic's coding benchmark, the flagship advisor pairing landed about on the executor model's own effort curve, so the advisor bought roughly what more effort did. The team should sweep effort on the executor, price the stronger model alone in cost per completed task, and add the advisor only if the pairing beats both on its own pipelines.